A 600-token prompt falls under the 1024-token prompt-cache minimum of Claude Opus 4.8 but clears the 512-token minimum of the model that followed it, Claude Opus 5. Traffic moved to Claude Opus 5 also leaves the combined Opus 4.x rate-limit pool and draws on a separate bucket. The model's 1M context window is the default as well as the ceiling, output can run to 128K tokens, and fast mode is offered nowhere but the Claude API.